A furniture retailer's room-design assistant will reach Claude through whichever cloud each regional team already uses. One engineer has started a spreadsheet to translate experimental feature names from cloud to cloud.

The translation column can go. A Claude beta name is identical on every platform that accepts it. The spreadsheet does need a column for support, since a given platform may not accept a given beta.

The delivery method is shared as well. Like the Claude API, these four platforms take the names in the `anthropic-beta` header:

* Claude in Microsoft Foundry
* Claude Models on Google Cloud (Google managed)
* Claude Models on Google Cloud (Anthropic managed)
* Claude Platform on AWS

Several names belong in one comma-separated header, because the Google managed platform reads only one. Amazon Bedrock is a separate case: its `bedrock-mantle` endpoints use the header, and its InvokeModel API reads the names from the request body.